**Thinking got dropped, there's no pattern in the diagnosis, and my diff of the two requests is empty. Digests match too. What bug in my code am I missing?**

None, in this case. Preserved thinking on the Claude API verifies replayed `thinking` blocks against the conversation before them, and history edits are normally diagnosed with a pattern word. When you get a drop or a 400 with no pattern, on a pair of requests where nothing you sent differs, the diff shows no change and the digests agree, your harness is not at fault.

Report the request id to Anthropic. Confirm first that the pair really is identical in everything sent, since a model switch can also drop thinking with no pattern.